Two weeks are blocked out on the calendar of a flashcard app's team for redoing every prompt. The app generates vocabulary decks with Claude Opus 4.8 and is about to move to Claude Opus 5, and the team assumes its old wording will break.

Most of that time can probably go elsewhere, because Claude Opus 5 performs well out of the box on existing Claude Opus 4.8 prompts. The team can carry the prompts over and tune only the behaviors that need it.

One inherited item does need fresh testing: the effort default. Effort controls how much the model thinks, and a value chosen for a prior model calls for a new effort sweep, which means running the team's own evals across the levels. On Claude Opus 5 the default is `high`, while `low` and `medium` produce strong quality with a fraction of the tokens and latency.